**Restrict to your organization** is the Claude Tag access setting for Team plans. When an Owner turns it on, Claude in Slack is limited to people who have a Claude account in that organization, replacing the default under which anyone in the connected workspace can invoke Claude in channels. The setting has one stated exception: it applies only outside Slack Connect channels. An Owner finds it on the **Advanced** tab of the **Slack** page.